**MCP tunnel: a route, not a host**

An MCP tunnel on Claude Platform (research preview) routes traffic to one or more MCP servers located in your private network. Hosting is outside its job. The tunnel never runs the servers for you, so having at least one MCP server already running in your network is a prerequisite for a tunnel deployment.